The Advanced AI Safety Addendum is the first item to handle when turning on data sharing for Claude Opus 5.6 on Claude Models on Google Cloud (Google managed). Data sharing gives Anthropic access to your prompts to the model and its responses. Consent to the addendum for your project in Model Garden. Next, open the Claude Opus 5.6 model card, click **Enable**, answer the questions, and accept the terms. Holders of a private offer accept it in Cloud Marketplace instead and enable the model's location with the `enableModel` API. A per-location `setPublisherModelConfig` request follows these steps.